Hana's operations agent at a hotel chain can act on bookings, housekeeping and billing. To keep requests lean, she adds and removes the functions available to Claude as the conversation moves between topics. Her cache hits have collapsed, and she wants to know why.

Tools sit in the cached prefix of a Claude API request, the leading portion of context that the API stores and later matches against. Adding a tool or removing one invalidates that cache, so each of Hana's swaps discards it.

Anthropic's April 2, 2026 article on agent harness design lists this under the principle "Carefully manage tools." For dynamic discovery, where the needed tools aren't all fixed in advance, Anthropic recommends tool search, which appends without breaking the cache. Hana should stop editing the tool list mid-session and rely on tool search when new tools are needed.